The designer who maintains a bank's slide templates wants to know what sizes Claude will aim for in headings when it fills in a deck, so she can see how they compare with her own.

Anthropic's financial-services repository includes a pitch-deck skill, in the Pitch Agent plugin, that gives typical ranges for the upper levels of an investment banking slide. A slide title is 40-48pt bold. A subtitle, such as a market definition or slide descriptor, is 18-22pt bold. A section header like "Key Projections" or "Commentary" is 14-16pt regular. A block label like "Segments Included" or a "Definition" sidebar is 12-14pt regular.

These are described as typical ranges, to be adjusted to the template's specifications. If her template sets its titles at a different size, the skill's direction is to adjust to it rather than hold to the 40-48pt range.